**I assumed a `SessionStart` hook always means a brand-new session, but I've heard it covers other cases. How do I tell them apart?**

Read the `source` field. In the TypeScript Agent SDK, `SessionStartHookInput` reports one of five values there: `"startup"`, `"resume"`, `"clear"`, `"compact"` or `"fork"`. Logic meant for only one case should branch on it. The type also declares seven optional fields: the strings `agent_type`, `model` and `session_title`; the numbers `seconds_since_last_response`, `context_tokens` and `estimated_cache_write_usd`; and the boolean `prompt_cache_likely_expired`. Any of them can be missing.

```typescript
function onStart(input: SessionStartHookInput) {
  if (input.source === "resume") {
    console.log(input.seconds_since_last_response, input.prompt_cache_likely_expired);
  }
}
```